**A first Skills session, in order**

This sequence traces a developer's path through the Claude Skills Cookbook (anthropics/claude-cookbooks), from setup to cleanup.

**1. Configure access.** Run `cp .env.example .env` and put your key in `.env`. This is the cookbook's fix for `ValueError: ANTHROPIC_API_KEY not found`. A second setup failure, `Error: Skills feature requires beta header`, is resolved by using the correct beta headers shown in the notebooks.

**2. Pick a pre-built skill.** Claude comes with four: `xlsx` for Excel workbooks with formulas, charts and formatting; `pptx` for PowerPoint presentations with slides, charts and transitions; `pdf` for formatted PDFs with text, tables and images; and `docx` for Word documents with rich formatting and structure.

**3. Find the file ID.** After the skill has run, the cookbook's Excel example loops over `response.content`, looks for a `tool_result` block whose output contains a `file_id`, and stops at the first match.

**4. Download and save.** The content is fetched and written to a file opened in `"wb"` mode:

```python
file_content = client.files.download(file_id=file_id)
with open("outputs/budget.xlsx", "wb") as f:
    f.write(file_content.read())
```

The call is on `client.files` because, as the cookbook states, the Files API is GA (generally available) in the Anthropic SDK 2.x. The older `client.beta.files` namespace continues to work.

**5. Inspect or clean up.** Besides `download`, which returns binary content, three methods are shown. `client.files.retrieve_metadata(file_id=...)` gets a file's metadata. `client.files.list()` lists all files, and iterating over `files.data` gives each one's `filename` and `created_at`. `client.files.delete(file_id=...)` removes a file.